Sellers and go-to-market (GTM) teams that sell to government and other public sector buyers have a plugin aimed at them in the Claude marketplace on claude.com. The promise in its tagline is early discovery: "Find & Win Public Sector Opportunities Early". The plugin carrying that tagline is Pursuit, and its marketplace page offers an "Add to Claude" link alongside a list of 24 tools.